While debugging a payments service, a freelance developer traces a problem into a class inside Anthropic's Java client library. She wants to correct it by hand and send the fix upstream, but she suspects a tool wrote the file and might overwrite her work later.

Her suspicion is partly right. According to the CONTRIBUTING.md of the anthropics/anthropic-sdk-java repository, most of the Anthropic SDK for Java is generated code, meaning a generator produces it. Manual edits are not wiped out, though: modifications to code are persisted between generations. The warning is that they may result in merge conflicts between manual patches and changes from the generator. She can submit the hand-written fix knowing that it will survive regeneration, and that it may later conflict with what the generator changes.